**GitHub REST calls on a self-hosted runner without the GitHub CLI**

Some macOS and Linux machines that serve as Claude Code self-hosted runners have no GitHub CLI installed. For sessions on those machines that rely on Anthropic-managed git, version 2.1.287 supplied its own substitute command, limited to REST requests. Anthropic's changelog lists the addition under the self-hosted runner and describes it as a built-in `gh api`.